**Marketplace `ref` in Claude Code plugins**

The `ref` of a Claude Code plugin marketplace can pin the marketplace to a commit. Claude Code 2.1.325 (November 13, 2026) changed it to accept the full ID of any commit on a branch or tag. There is a compatibility cost: clients before 2.1.325 are unable to clone a pin like that, and a marketplace pinned this way stops loading on them.